**I'm writing my own client for the Managed Agents API and was about to wire vault updates to PATCH, like most REST APIs I've used. Is it PATCH or PUT, and is it the same for the secrets inside?**

Use POST in both cases. Claude Managed Agents (beta) updates a vault, and also a credential, which is an individual secret inside a vault, through a POST to that resource's own path:

```
POST /v1/vaults/{vault_id}
POST /v1/vaults/{vault_id}/credentials/{credential_id}
```

The first is UpdateVault and the second is UpdateCredential. Because creation uses POST too, the path tells the operations apart: creating goes to the collection (`/v1/vaults` or `/v1/vaults/{vault_id}/credentials`), while updating ends in the ID of the thing being changed. Include `anthropic-beta: managed-agents-2026-04-01` on these requests.